# Exercises: predict the result of a Claude API cost query

Each exercise uses the beta endpoint `GET /v1/organizations/analytics/cost` (Get Cost By Dimension), where `group_by[]` splits cost into rows and filters restrict which usage is counted.

**Exercise 1.** A request sets `group_by[]=tags.claude_apps[cost_code]`. Chat A has no `claude_project_id` and carries its own `cost_code`. Chat B sits in a claude.ai Project that has a `cost_code`. Chat C sits in a Project with none. What value does each one's usage show?

*Answer.* A shows the chat's own value, B shows the Project's value, and C shows null.

**Exercise 2.** Someone sets `cost_code` on a session while it is in a Project. Can a report depend on that value?

*Answer.* No. A value set on a chat or session while it's in that Project may or may not count.

**Exercise 3.** A request lists all five values of `claude_tag_categories[]`: `dm`, `engaged`, `monitoring`, `proactive` and `scheduled`. Is that the same as omitting the filter?

*Answer.* No. The filter selects Claude Tag (Claude in Slack) usage by spend category, and usage without a category never matches.

**Exercise 4.** What separates `context_windows[]=0-200k` from `group_by[]=context_window`?

*Answer.* The filter keeps one context-window pricing tier and discards the other, `200k-1M`. The grouping keeps both tiers and reports each one's cost separately:

```
GET /v1/organizations/analytics/cost?starting_at=2026-03-01T00:00:00Z&group_by[]=context_window
```